**A `code-reviewer` subagent with two hooks in Claude Code**

The `hooks` field in a Claude Code subagent's frontmatter can hold several hooks at once. In this `code-reviewer` subagent, `PreToolUse` with the matcher `"Bash"` validates Bash commands, and `PostToolUse` with the matcher `"Edit|Write"` runs a linter after file edits. If the subagent is project-level, its folder must be trusted for the hooks to run.

```yaml
---
name: code-reviewer
description: Review code changes with automatic linting
hooks:
  PreToolUse:
    - matcher: "Bash"
      hooks:
        - type: command
          command: "./scripts/validate-command.sh"
  PostToolUse:
    - matcher: "Edit|Write"
      hooks:
        - type: command
          command: "./scripts/run-linter.sh"
---
```